# Tuning dynamic workflows in Claude Code

A dynamic workflow is a workflow that Claude writes and that can involve many agents. Two Claude Code settings shape how these workflows start and how large they grow. Both are accepted in user, project, local, or managed settings.

**Starting a workflow by keyword.** Out of the box, typing `ultracode` in a prompt triggers a dynamic workflow, because the Boolean `workflowKeywordTriggerEnabled` defaults to `true`. With `false`, you can type the word and nothing is triggered. The `/config` menu labels this option **Ultracode keyword trigger**. The switch is narrow: the `ultracode` effort setting, the `/workflows` command, and saved workflow commands keep working as before.

**Sizing a workflow.** The string setting `workflowSizeGuideline` tells Claude how many agents to aim for:

| Value | Target |
| :- | :- |
| `"small"` | fewer than 5 agents |
| `"medium"` | fewer than 10 agents |
| `"large"` | fewer than 50 agents |
| `"unrestricted"` | no guideline; Claude sizes the workflow to the task |

Claude receives this value as advice, and Claude Code does not enforce it as a cap. The default is `"medium"`, except for users signed in on a Pro plan with Claude Code v2.1.271 or later, who get `"small"`. The `"small"` value is the one to pick for bounding what a workflow spends.

```json
{
  "workflowKeywordTriggerEnabled": false,
  "workflowSizeGuideline": "small"
}
```

The size can also be chosen interactively through **Dynamic workflow size** in `/config`, a choice saved in `~/.claude.json`. When a settings file sets `workflowSizeGuideline`, the file's value wins over that choice, and Claude Code hides the row for as long as the key stays set.